A freelance developer who reads through large inherited codebases wanted to estimate the cost of a long refactoring job, and needed to know which model the Fable option in Claude Code would give her. The answer came with Claude Code 2.1.321, released on November 9, 2026. That version added Claude Fable 5.2, whose model ID is `claude-fable-5-2`, and made it the default Fable model. Claude Fable 5.2 was listed with 1M context, which suits work that has to keep a lot of code in view. The release gave its price as $8/$40 per Mtok (million tokens), with cache reads at $0.20 per Mtok. The cache-read figure belongs to Claude Fable 5.2 and should not be applied to other models. To confirm that her installation was 2.1.321 or later, she could run:

```
claude --version
```